**Q: Messages from my other Claude Code sessions show up as just one line. How do I read the whole thing?**

Press Ctrl+O to expand the full body. The one-line view is the default that Claude Code 2.1.247 (August 26, 2026) introduced for cross-session peer messages, which are messages sent to a session by another Claude Code session. That release changed them to collapse into a preview with this format:

```text
Message from @<sender>: <first line>
```

The preview shows who sent the message and its first line only. The remaining lines aren't lost when a message is collapsed, and Ctrl+O brings them into view. If a preview looks incomplete, expand it before deciding what the other session meant.